Ingrid's gift shop sold no ceramic vases in four weeks, and her spreadsheet shows an error where the "days left" figure should be. A line of ornaments has not sold yet either, although the holiday period that she identified for them has begun.

The inventory-planner skill in Anthropic's Small Business plugin calls an item with no units sold in 28 days zero velocity. It tells Claude never to compute days of cover, the number of days stock will last, for such items: nothing is selling, so nothing is running out, and the number is either an error or nonsense. The vases are reported as a slow mover with the cash tied up in them.

The one exception is an item inside a season the owner has named. Ingrid's ornaments go on a dated watch list instead of the clear-out list.